The ux-copy skill in Anthropic's Design plugin has an output template with four sections. Recommended Copy gives the proposed wording for the element. Alternatives is a table of three options, A, B and C, with Copy, Tone and "Best For" columns. Rationale explains why the copy works in terms of user context, clarity and action-orientation. Localization Notes tells translators what they should know: idioms to avoid, character expansion and cultural context.